`has_more` is the field that tells a caller whether an Admin API member or invite list for Claude Enterprise has further pages. It arrives next to the `data` array, `first_id` and `last_id`, and paging goes on until it reads `false`. Requests take `limit` (20 by default, 1,000 at most) and no more than one of `before_id` or `after_id`. This member-list response is a final page:

```json
{
  "data": [
    {
      "type": "user",
      "id": "user_01AbCdEfGhIjKlMnOpQrSt",
      "email": "jane@example.com",
      "name": "Jane Smith",
      "role": "user",
      "added_at": "2026-06-12T09:14:03Z"
    }
  ],
  "has_more": false,
  "first_id": "user_01AbCdEfGhIjKlMnOpQrSt",
  "last_id": "user_01AbCdEfGhIjKlMnOpQrSt"
}
```